**I'm new to sales ops. When people ask Claude Tag about "deals" and "accounts", aren't those the same thing?**

They are two different records. When Claude Tag pulls CRM state into Slack, a deal means a sales prospect tracked in a CRM like Salesforce or HubSpot, and you will also hear it called an opportunity. An account is a customer record. The distinction shows up in what you ask for. This message is about deals:

```text
@Claude which deals are stuck in stage 3, and how long has each been there?
```

This one is about an account:

```text
@Claude brief me on Initech before my 2pm: account history, recent activity, and anything discussed in this channel lately.
```

Both require the Slack channel to have a Go-to-market connection.